If a request to delete a Skill through the Claude API fails with HTTP status 400, the place to look in the response body is `error.details.error_code`. Two specific values are listed there for the Delete Skill endpoint: `organization_on_hold` and `claude_code_key_creator_not_member`. The status alone does not distinguish them, as they share 400. Error handling should also allow for the general HTTP errors that every method can produce.